**Do I have to hook up a legal research database before the Claude for Law School Clinics plugin will run?**

No, but its README tells you to connect a research tool first, because the citation guardrails depend on one. The plugin, `legal-clinic` in Anthropic's claude-for-legal GitHub repository, works either way. Without a research tool, two things change. Every citation gets the tag `[verify]`, meaning someone has to check it, and the reviewer note above each deliverable records that sources weren't verified. With a research tool connected, the plugin does more of the verification for you, so students and supervising attorneys have fewer unchecked citations to chase.